`ge`, `gt`, `le`, and `lt` from Pydantic, its `multiple_of`, `max_digits`, and `decimal_places`, and the `example` keyword aren't part of JSON Schema, and Claude structured outputs judge them by location. On an object, or next to `anyOf` or `$ref`, they return a 400 error. Anywhere else the Claude API accepts them and doesn't enforce them. The behavior covers JSON outputs and tools with `strict: true`, while some rules and limits differ on Claude 5.5 and earlier models.